Live transcription in the Zoom Video SDK for Windows is started by calling `startLiveTranscription()` on the helper returned by `sdk->getLiveTranscriptionHelper()`. A broadcast is started by calling `startBroadcast()` on the object returned by `sdk->getBroadcastStreamingController()`, which is named a controller. Entering a subsession means passing its ID to `joinSubSession(id)`, a method reached through `sdk->getSubSessionHelper()`.